Each night a teardown script wipes the staging cluster of a legal-research prototype, looping over every release with `helm uninstall`. A new release has just joined the list: `cma-sandboxes`, Anthropic's Helm chart that runs one Claude Managed Agents (beta) sandbox per session.

That loop is unsafe for this chart. Run alone, `helm uninstall` deletes the chart's network policies but leaves the sessions' sandboxes running, now without those policies. By default, those policies are what block private address ranges and the cloud metadata server.

The script needs a special case. First stop the dispatcher, the component that polls the work queue and starts pods, and delete the sandboxes. Only then remove the chart. Follow the order given under "Removal" in the chart's install guide in the `anthropics/anthropic-cli` GitHub repository.